**Step EX-3 of tres-wallets-upload: collecting credentials**

Step EX-3 of the tres-wallets-upload skill, part of the TRES Finance plugin for Claude Code, tells Claude to collect exchange credentials in plain conversation and not to render an HTML widget. Fields may be requested one by one or all at once. The prompt template reads:

```
To connect <Exchange Name>, I need the following:

**Account Name** (required) — a friendly name for this account in Tres
**API Key** (required)
**API Secret** (required, will be stored securely)
**Tags** (optional) — comma-separated tags

Please provide these values. Keep API secrets private — do not share them in public channels.
```